Three Sonnet generations have powered a community theater's ticketing bot, and its volunteer developer keeps a single constant named "function overhead" for all of them. Forecasts drift with every upgrade.

One constant cannot work, because the Claude API's automatic tool use system prompt, added when a request provides at least one tool, has a size per model and per `tool_choice`. With `auto` (the default) or `none`, Claude Sonnet 5.6 uses 285 tokens and Claude Sonnet 5.5 uses 286; neither has a listed count for `any` or `tool`. Claude Sonnet 5 uses 354 tokens with `auto` or `none` and 474 with `any` or `tool`. Claude Sonnet 4.6 uses 497 and 589 respectively.

The fix is a lookup keyed on model and `tool_choice`. The seat-availability tool's definition, calls and results are counted separately and added on top.